**Quickest win on a Claude bill is swapping the model, surely? We have no quality tests yet, but it seems like a small edit.**

Small edit or not, a model swap is the riskiest cost-saving change for a Claude app that has no eval to measure quality against. It belongs at the end of the list. Work through the levers in this order:

1. Caching
2. Input trimming
3. Agent-loop hygiene
4. Output
5. Batch
6. Effort
7. Model

That ordering applies to the no-eval case specifically. With an eval in place, you can detect when a stronger model at lower effort is the cheaper combination, so an eval-driven cost search explores model and effort early.